**Messages: origins and effects**

Messages in a Claude Managed Agents session with async tools (beta) have two origins: you, or the session itself. Those from inside the session are a subagent's reply, a follow-up from the primary thread, and the notice that a workflow run ended. A message that arrives ends the agent's wait. If the agent reads it before the turn ends, it continues that turn. A turn lasts until no script is open, unless a stop ends it.